Eight programming languages are covered by one open-source Agent Skill from Anthropic, which hands Claude best practices, SDK documentation and up-to-date API reference material. There are two ways to get it. It arrives bundled with Claude Code, and it is available to install from Anthropic's skills repository on GitHub (https://github.com/anthropics/skills), home to the open-source Skills that Anthropic offers beyond its pre-built document Skills. Its name is the Claude API skill.